A CLAUDE.md generated by the `/init` command in Claude Code is a starting file that should be trimmed. The test for each line is whether a new joiner would need it on day one. Three kinds of content stay: the build, test, and lint commands; the conventions that matter; and the things Claude keeps getting wrong. CLAUDE.md is the context file Claude reads as each session starts.